After splitting her market-research assistant into a lead agent and four helpers, an analyst sees her token bill climb while reports arrive no faster than before. The logs show each helper starting only when the previous one finishes. Anthropic's April 2026 article on multi-agent coordination patterns warns about this in the orchestrator-subagent pattern, where an orchestrator delegates subtasks to subagents and synthesizes what they return. Sequential execution limits throughput. Unless they are explicitly parallelized, subagents run one after another, so the system incurs multi-agent token costs without the speed benefit. Parallel execution is therefore something the analyst has to set up deliberately. Since her four helpers research separate questions, explicitly parallelizing them addresses the problem that Anthropic describes.